**Troubleshooting design-doc drafts in Claude Cowork**

*I cannot find `/system-design`.*
That skill ships with the Engineering plugin, where it is pre-structured to complete an RFC template and search your wiki for prior art. If your admin manages plugins and it is not available yet, skip it. An ordinary prompt asking Claude Cowork to write the design doc works without the plugin.

*I want Claude to use Confluence, but I do not know which connector to add.*
Add Atlassian Rovo. That connector provides Confluence access along with Jira. With it connected, Claude can look up previous RFCs and architecture pages and write the new doc into your engineering space.

*The draft ignores what the team tried before.*
Request prior art in so many words, for example "Look up prior art and architecture constraints." The explicit request has Claude search the wiki and past RFCs and cite earlier attempts.

*The proposal argues for one option only.*
Require "two or three approaches with trade-offs." Forcing several candidates gets you a real trade-off table.

*The structure and tone do not sound like our team.*
Put an example that you like into the working folder, the folder you pointed Claude at. Claude matches the example's structure and voice.

*I do not know which parts of the draft to check first.*
Add "flag anything you're not confident about" to the prompt. The flags mark the places to start your review.